To find out where Claude can reach the firmware repository from Slack, an engineer at a smart thermostat maker runs this Python script and gets back two rows, fewer than the team expected.

```python
import anthropic

client = anthropic.Anthropic()

targets = client.beta.organization.claude_tag.bundles.targets.list(
    "capp_011CZkZjLP1cWxj5EtMmdgbq"
)

for target in targets:
    print(f"{target.id}: {target.type}")
```

The call belongs to the Claude Tag API (beta, Claude Enterprise organizations only). It lists the targets of a Bundle, which is a named set of access such as connectors and repositories. Targets cover just two kinds of attachment, channels and workspaces, and a workspace target also covers that workspace's channels.

A Bundle can be attached to other things too, such as the Slack defaults (organization-wide values set in claude.ai) or a rule that covers many channels. Those attachments never appear as targets, so the engineer opens claude.ai to check for them before trusting the two rows.